**Case study: the wrong ninety transcripts**

Dev started a dream on `claude-opus-5-6` to tidy his sales assistant's memory. In Claude Managed Agents, a dream (research preview on the Claude API) is an asynchronous job that builds a new memory store from an existing one plus past sessions. He noticed `usage` climbing while the status read `running`, which is normal, and then saw that the ninety session IDs belonged to another agent. Dreams typically take minutes to a few hours depending on how many transcripts go in, so he chose not to wait.

```python
client.beta.dreams.cancel(dream.id)
```

The Python SDK call moved the dream to `canceled` immediately. His wrapper retried the request by accident, harmlessly, because canceling a `canceled` dream is an idempotent no-op. He wanted the final token count, so he polled until `usage` stopped changing; those fields might update for a few more seconds while in-flight work winds down.

The canceled run left an output store with partial contents. Archiving the dream would not have removed it, so he looked it over and deleted it through the Memory Stores API. His original store was intact, as a dream never modifies or deletes its inputs.

A second dream, with the right sessions, reached `completed`, the point at which the `memory_store` entry in `outputs` refers to a fully populated store. He reviewed this ordinary workspace store in the Claude Console and attached it in place of the old one:

```python
output_store_id = next(
    output.memory_store_id for output in dream.outputs if output.type == "memory_store"
)

session = client.beta.sessions.create(
    agent=agent_id,
    environment_id=environment_id,
    resources=[{"type": "memory_store", "memory_store_id": output_store_id}],
)
```

Attaching it alongside the input store was also possible, as was deleting or archiving it after a poor review.